Marta, an Owner of a Claude Enterprise organization, wants a usage analysis covering only her marketing staff. She clicks "New report" in **Analytics > Smart reports** and finds no way to pick a team.

When creating a Claude smart report, the option to select a specific team or department is available only under one of two conditions. Either the organization has at least one RBAC group, meaning a group that uses role-based permissions, or it uses SCIM provisioning (user data synced from its identity provider) and the user payload contains department or cost center fields.

Marta can meet the first condition by creating a group manually in **Organization settings > Groups**, or by syncing groups from the identity provider if her organization uses SCIM directory sync. She can meet the second by having the identity provider pass department and cost center as SCIM attributes.